A program manager at a logistics firm has been asked to report on how well staff use the AI tools introduced last year. She has no budget for a large survey project and wants a short session that explains where to begin.

Anthropic's webinar "Measuring AI Fluency at Your Organization" was aimed at that need. It was scheduled for October 13, 2026, from 12:00 to 12:45 PM PT, a 45-minute slot. Anthropic billed it as a practical look from Kristen Swanson, Head of AI Fluency at Anthropic, at how to measure AI Fluency across an organization, meaning whether people are getting good at AI. The description promised three things: what to look at beyond usage, how to collect it "without a huge lift," and what good looks like. Shannon McNeil and Brittney Pelfrey, both in Customer Success at Anthropic, were also listed as featured speakers.